**When purchased seats cap joining by link in Claude**

Filling every purchased seat halts invite link joins only on sales-assisted Claude plans and those bought through AWS Marketplace. A self-serve Team organization is capped instead by the most seats its plan permits, however many it has bought so far. After purchase, a self-serve Enterprise plan has no cap at all. This plan-dependent cap is the seat limit, and reaching it makes link requests wait for an admin.